Channel rules in Claude Tag can overlap, with more than one name pattern matching the same Slack channel, and two tiebreakers decide whose self-hosted environment is used. Scope comes first: a rule on the channel's workspace is preferred to a rule for all workspaces. Among rules in one scope, Claude picks the pattern containing the greatest number of non-wildcard characters. For a channel named `inc-db-42`, a rule for `inc-db-*` therefore beats a rule for `inc-*` in the same scope.